**I want Claude to drive my own Playwright setup through the browser use tool. Where do I plug it in?**

Write a driver: a subclass of `BetaAbstractBrowserToolset20260801`, the browser toolset class that is in beta in Anthropic's Python and TypeScript SDKs. The import path depends on the language:

```python
from anthropic.tools.browser import BetaAbstractBrowserToolset20260801
```

```typescript
import { BetaAbstractBrowserToolset20260801 } from "@anthropic-ai/sdk/helpers/beta/toolsets";
```

Each browser action becomes a member method on your subclass, such as `navigate`, `screenshot`, or `left_click`. The method hands the work to your own backend, meaning a wrapper around a browser automation library like Playwright. The SDK sends each call that passes your configured checks to the driver and builds the `tool_result` from what the method returns.